**We copied the model name from a tutorial months ago and never revisited it. Worth a second look now that users complain about waiting?**

Yes. Choosing the appropriate model is one of the most direct ways to reduce latency on the Claude API, because Anthropic offers a range of models whose capabilities and performance characteristics differ.

Start by writing down what your use case requires on two counts: how fast a response has to arrive, and how good the output has to be. Then pick the model that best fits both. If speed turns out to be critical, Claude Haiku 5.5 has the fastest response times while maintaining high intelligence. Make the change once your prompt already works well, so that you know what top performance looks like.